**Extracting nutrition facts from food labels with Claude. Can the schema just say "an object of nutrient names to amounts"?**

Spell the nutrients out instead. In a schema for Claude structured outputs, every object should list each of its keys. A map, dictionary, or record type names no keys, which leaves Claude with nothing listed to fill in. In the TypeScript SDK, a Zod object with explicit fields does the job:

```typescript
import { z } from "zod";

const NutritionSchema = z.object({
  calories: z.string(),
  protein: z.string(),
  sodium: z.string(),
  contains_nuts: z.boolean()
});
```

Wrap it in `zodOutputFormat()` from `@anthropic-ai/sdk/helpers/zod` and send it as `output_config.format`. The rule applies to nested objects as well as the top level, and it holds whichever SDK language generates your schema.